**Pairing session: clicking through the AWS KMS wizard for a Claude CMEK key**

Priya is sharing her screen with Tomas while she builds the AWS KMS key for their organization's customer-managed encryption key (CMEK) setup in Claude. The CMEK key policy is already filled in and open in her editor.

**Priya:** The KMS console is open. Straight to **Create key**?

**Tomas:** Switch to the key's region first. Any commercial region works, but we picked `us-east-2` for the lowest latency. Then **Customer managed keys**, then **Create key**.

**Priya:** Symmetric, and "Encrypt and decrypt". Done?

**Tomas:** Open **Advanced options** too. Key material origin should be KMS, and regionality should be Single-Region key.

**Priya:** For the alias I'll type `anthropic-cmek`. Now it wants key administrators. Shall I tick my own role?

**Tomas:** Select nobody. The `AccountRootAdmin` statement in our policy allows `kms:*` on `"Resource": "*"` for `arn:aws:iam::<AWS_ACCOUNT_ID>:root`, so our AWS account already has full admin control.

**Priya:** Usage permissions are next. Does Anthropic go under **Other AWS accounts**?

**Tomas:** No. Add nothing there and pick no key users, since the policy grants the access that's needed.

**Priya:** At **Edit key policy**, do I append our statements?

**Tomas:** Click **Edit** and overwrite the whole thing with our policy. Click **Next**, then **Finish** on the Review step.

**Priya:** Created. Anything left for me?

**Tomas:** Open the new key in **Customer managed keys** and copy its ARN. Lena is adding the key in Claude and needs that ARN, just as you needed the Anthropic organization ID from her to write the policy.